**Where an API key or bearer token can't replace the subscription in Claude Code**

A developer might add `ANTHROPIC_AUTH_TOKEN` or `ANTHROPIC_API_KEY` to an environment expecting Claude Code to authenticate with that value in place of their Claude subscription. In one kind of session that expectation fails: the subscription credentials stay in use every time, whichever of the two variables is set. That is how Claude Code cloud sessions work.